The owner of a secondhand bookshop gets a text whenever the shop's pricing agent stops, and it always says "Job ended." She wants to know whether to shelve the books, tap approve or call the developer.

Claude Managed Agents supplies that distinction in `stop_reason.type` on each `session.status_idle` event:

| Value | Meaning | Possible text |
|---|---|---|
| `end_turn` | Normal completion | "Prices are ready." |
| `retries_exhausted` | Terminal failure | "Pricing failed." |
| `budget_reached` | Paused at the spend cap | "Spending limit hit." |
| `requires_action` | Waiting for a client-side event | "Your answer is needed." |

After `retries_exhausted`, `sessions.retrieve()` gives the error state. After `budget_reached`, no event resumes the session; only changing or removing its `budget` does. On `requires_action`, the client sends the tool confirmation or custom tool result and keeps listening. On a self-hosted sandbox, that value with nothing pending means the worker failed its work item.